Paying participants does not count as a benefit of a trial, regardless of whether the money is meant to encourage enrollment or to make up for time and inconvenience. Incidental care is likewise not counted. What does belong is any potential gain of a physical, psychological, social, legal or other kind, immediate or long-range, for the individual participant or for society at large. These rules come from Section 2.3.2, Known Potential Benefits, of `FDA-Clinical-Protocol-Template.md`, which the clinical-trial-protocol skill includes in the anthropics/healthcare repository.